**Q: When the Zoom Video SDK for Windows does something I didn't expect, where should I look before I start debugging?**

A: Look at Zoom's official samples. The Zoom plugin's video-sdk/windows skill says to always check them before troubleshooting unexpected SDK behavior. They show correct patterns in four areas: message pump implementation (the Windows message loop that delivers SDK callbacks), audio connection strategy, error handling and memory management. Comparing your code with a sample in those areas comes first. The skill describes VSDK_SkeletonDemo as the simplest sample, and the official repository is github.com/zoom/videosdk-windows-rawdata-sample.